A Workspace update on the Claude API can end partway, with part of what it asked for possibly stored and the rest not. The fix is to resend the identical request to `POST /v1/organizations/workspaces/{workspace_id}`, which completes the work without applying saved changes a second time. Update Workspace marks this uncertain state with an HTTP 503 response whose error code is `change_outcome_unknown`.